Turning a matter's documents into a timeline means finding the dated events, dropping repeats and marking which ones count. In Anthropic's `litigation-legal` plugin (claude-for-legal repository), events are pulled from declared document sources and from uploaded files, then de-duplicated, and each one receives a significance tag based on the theory of the matter. The skill that does this work is `chronology`.